**We have a shared build server with spare capacity. Good place for the self-hosted Claude Managed Agents Compose stack?**

Only if that server holds nothing you need to protect. Agent tools run in containers on the Docker host, so whatever machine you choose is where agents do their work.

Check the network exposure too. The stack serves plain HTTP on port 8400, and by default it publishes that port solely on the host's loopback address, `127.0.0.1`. There is an exception: with some Docker Engine releases earlier than 28.3.3, other machines on the host's local network can also reach the port. The stack's prerequisites call for the latest Docker Engine, and the whole Compose setup is meant for development rather than production.